Elena freelances for four clients, and she keeps a text note for each codebase that explains how to build it and how the folders fit together. She pastes the right note at the start of every Claude Code session.

The `/init` command in Claude Code replaces that habit. It scans the project and writes a file named `CLAUDE.md` containing the build commands, architecture and conventions. Every future session loads the file automatically, so Claude starts with context and Elena pastes nothing.

She starts `claude` in a client's repo and types:

```
/init
```

The time to run it is once, early, in any repo she will work in more than once. For Elena that means a single run in each of the four client projects.